**Fields of `ccr_cross_session_message_accepted`**

`ccr_cross_session_message_accepted` is the Compliance API activity for a message accepted from a user's Claude Code cloud session into another of that user's sessions that requires a trusted device. The message text is not recorded. The activity carries identifiers: `message_id` is the message as it appears in the receiving session's transcript, `sender_session_id` is the session that sent it, and `target_session_id` is the session that received it.

```json
{
  "type": "ccr_cross_session_message_accepted",
  "message_id": "csev_01HX...",
  "sender_session_id": "cse_01HX...",
  "target_session_id": "cse_01HX..."
}
```